Whether a refused Claude Code request came with a `stop_details.explanation` in the API response is recorded as `true` or `false` in `has_explanation` on the `claude_code.api_refusal` OpenTelemetry event. Whether it came with one of the defined `category` values, such as `"cyber"`, is recorded the same way in `has_category`. Refusals that the API's server-side fallback retried on another model (`server_fallback_hop` is `true`) omit `has_explanation`, and versions before v2.1.341 omit `has_category` for them as well. Which try was refused, with the first numbered `1`, appears in `attempt`.